When a developer compares Claude Opus 4.8 ($5 input, $25 output per million tokens) with Claude Opus 5.6 ($4 and $20), the base rates tell only part of the story for an application that uses prompt caching. A cache read costs 10% of the base input price on Claude Opus 4.8 but 5% on Claude Opus 5.6. The full list of prices, with prompt caching rates and batch discounts included, is kept on the Claude Platform Pricing page: https://platform.claude.com/docs/en/about-claude/pricing.